A staffing agency owner is tired of receiving drafts that she has to rewrite line by line before sending. She wants to know whether anything screens the copy before it reaches her. The outreach-composer skill in Anthropic's Small Business plugin includes such a screen as Step 4.

Before showing the owner anything, Claude is to run every draft against `reference/slop_test.md`, a reference file that catches the specific patterns that make copy read as machine-written. The skill says of this check, "This step is not optional and it is not a formality." It describes the step as the difference between copy that gets sent and copy that gets rewritten by hand, and hand rewriting is the outcome the skill exists to prevent.